**Getting message text onto Managed Agents turn spans**

To see a Claude Managed Agents turn's input and output messages in an OpenTelemetry backend, changing the SDK client's `content_mode` won't help, because that option has no effect on spans the Claude API emits. The controlling setting is the content mode of the telemetry destination configured in the Console. When it is Full content, `gen_ai.input.messages` and `gen_ai.output.messages` appear on `anthropic.session.turn` spans. For the system prompt, look at a thread's first turn, which also holds `gen_ai.system_instructions`. A thread is one agent's conversation within the session. These spans are beta.